Some applications assemble prompts that contain text the end user never typed, and those prompts should reach Claude Code as written. The TypeScript Agent SDK marks such messages with `client_composed: true`. You can set that field on individual streamed messages when only certain turns need it. To apply it to all user messages, enable `verbatimPrompts`, which is otherwise `false`. The minimum versions are v0.3.280 for the TypeScript Agent SDK and v2.1.248 for Claude Code; SDK releases from v0.3.280 on bundle a Claude Code version that qualifies.

```typescript
import { query } from "@anthropic-ai/claude-agent-sdk";

const result = query({
  prompt: `Summarize this ticket:\n${ticketBody}`,
  options: { verbatimPrompts: true },
});
```